**Newer Bash installed, older Bash still running**

You ran a Homebrew install of a recent Bash on your Mac, yet the agent's shell commands still execute under version 3.2. This is the expected behavior for a macOS worker host in Claude Managed Agents self-hosted sandboxes (beta), and a host that will use memory stores also needs preparation first. The version stays at 3.2 because the system Bash at `/bin/bash` is the one invoked by the bash tool of the `ant` worker.